A pinned Claude for Outlook pane stays open as you change emails, but it does not lock Claude onto the email where the request began. Claude may act on the email you switch to while it is working. For a request that concerns a single email, either remain on that email until Claude finishes or confirm afterward that the result is about the email you meant.